**Q: I committed `"bypassPermissions"` as the default mode in our repo's `.claude/settings.json`, yet Claude Code keeps asking for approval. Did I mistype something?**

The value is spelled correctly, but it's in a file where it has no effect. Claude Code doesn't apply `"bypassPermissions"` or `"auto"` as `permissions.defaultMode` when the value sits in `.claude/settings.json` or `.claude/settings.local.json`. Moving it from one of those files to the other won't help.

Your prompts have a specific cause. When `"bypassPermissions"` is set in either file and no other settings file sets `defaultMode`, the session starts in Manual mode, which asks before most edits, shell commands, and network access. For a fully unattended run, use `claude -p "<prompt>" --dangerously-skip-permissions` inside a container, VM, or the sandbox runtime, as a non-root user on Linux and macOS.